A coding-assistant gateway receives model strings from many internal teams, some dated and some short aliases. The maintainer decides which throughput bucket each belongs to with a pile of prefix-matching rules.

The Rate Limits API, part of the Claude Admin API, removes the guesswork. Its entries are rate limit groups, and on `model_group` entries the `models` field lists every model ID and alias that counts against the group's limits. Finding a string in that list tells you its group. For other group types `models` is `null`, so the Python code below checks it first:

```python
client = anthropic.Anthropic()

group_for_model = {}
for entry in client.organization.rate_limits.list():
    if entry.models:
        for model in entry.models:
            group_for_model[model] = entry.group.id

print(group_for_model.get("claude-opus-4-5-20251101"))
```

The call needs Admin API credentials.